**My similarity metric runs from 0 to 100. Doesn't the hillclimb renderer just read the range off the data?**

The range comes from the metric's `scale` field, which is the upper bound of the raw score range. In the `hillclimb/v2` `state.json`, omitting it gives you a default chosen by `kind`: 1 for `"binary"` metrics, and 10 for both `"float"` and `"judge"` metrics. Your 0 to 100 score matches neither default, so set the bound explicitly:

```json
{ "id": "similarity", "kind": "float", "scale": 100 }
```

The same applies to any other range, such as a rubric that tops out at 5. A pass/fail metric or a score out of 10 can leave `scale` out.